**`onExtractNoMatch` in `sandbox.credentials.files`**

This field of a Claude Code `mask` entry decides what happens when `extract` or `decode`, the fields that locate a secret in the file, find nothing to mask. `"warn"`, the default, leaves the real file readable inside the sandbox, so set `"deny"` if the pattern might miss. `"deny"` makes the file unreadable. `"error"` stops sandbox setup until the configuration is fixed. Claude Code treats `deny` as `error` when the read block wouldn't be enforced, either because filesystem isolation is disabled or because a `sandbox.filesystem.allowRead` entry re-opens the path.